Before his agent touches the deployment folder, Farid has it call a checking tool on an MCP server. That server goes down from time to time, and he wants the guarded step to stop whenever the check cannot be completed.

His check is an `mcp_tool` hook, a hook that makes a call to an MCP tool. Version 0.3.328 of the Claude Agent SDK for TypeScript added `onFailure` to `mcp_tool` hooks in the `Settings` type. With the value `"block"`, a hook whose call fails blocks the action that it guards.

Farid updates to 0.3.328 or later and adds this field to the definition of the hook:

```ts
onFailure: "block"
```

If the call to his checking tool fails, the action behind the hook is now blocked.